A plant manager whose maintenance software is not connected to Claude asks whether a breakdown can still be carried through to tomorrow's report using only the nightly data dump. With the `breakdown-to-next-report` skill in Anthropic's Claude for Manufacturing plugin, it can. Running without Limble, or without any live CMMS (maintenance management system) connector, is the default, and the chain still runs end to end. Step 2, reading the evidence, takes maintenance history from a scheduled export rather than live tickets, and everything downstream is unchanged. The skill also says this is the chain that changes most without a connector, because it loses its real-time character. A breakdown is happening now and a nightly export is not, so the tickets closest to the event are exactly the ones missing from what Claude reads.